Two teams at a camera rental company are configuring the same kind of login setup for different tool servers. One team's plan lists two clients, the other's lists one, and each assumes that the other made a mistake.

Both plans can be right. When Keycloak is the authorization server for the workload authorization grants that a self-hosted Claude Managed Agents deployment signs, each MCP server has its own realm, and each realm has a client for the deployment. A second client, the introspection client, is needed only if the MCP server introspects tokens. The team whose server does so adds it with **Client authentication** on and **Standard Token Exchange** off. That team also adds a second **Audience** mapper to each client scope, with the introspection client in **Included Client Audience**. The team whose server doesn't introspect tokens leaves the second client out.